**When to send the next turn after streaming a reply**

An agent that fires its next request as soon as it learns the response `id` can get a 404. This happens with streaming on Claude API message threads (beta header `message-threads-2026-08-12`), where each continue request names the previous response through `"thread": {"type": "continue", "previous_message_id": "<previous id>"}`. The `id` shows up at the start of the stream, in `message_start`. The signal that you can continue from it is a different event, `message_stop`.